**Briefing: usage and estimated spend views in Claude for Government**

Anthropic's Claude changelog entry of Dec 17, 2026 announced that Claude for Government had gained views of usage and estimated spend. The release was labeled beta. It gave Organization Owners two ways to reach the same figures: a view inside the product, and the Analytics API, which was also released in beta.

*The view.* The place to look is the Breakdown tab. An Organization Owner who opens it sees usage and estimated spend divided by member, by product, and by model. The figures can be downloaded as a CSV file. The tab is in beta, and its arrival changes nothing for members of the organization.

*A limit on the spend figures.* Spend in this tab is an estimate, and it does not appear for every seat. Seats that Anthropic manages are shown with their usage, but no spend is displayed for them.

*The API.* The Analytics API is the route for moving usage and cost data into an organization's own tools. In Claude for Government it provides the same usage and cost endpoints that Claude Enterprise has.

*Status as announced on Dec 17, 2026:*

- Breakdown tab: beta, for Organization Owners
- Dimensions shown: member, product, model
- Export format: CSV
- Anthropic-managed seats: usage shown, spend not shown
- Analytics API: beta, with usage and cost endpoints matching those of Claude Enterprise
- Members: no change